**A cleanup habit from a knitting-pattern converter**

A developer's tool resizes knitting patterns with Claude. Each job's conversation sits in a Python list, and when the worker process exits, the list is gone. She plans to hand the loop to hosted infrastructure and assumes that finished jobs will vanish the same way.

With Claude Managed Agents (beta, header `managed-agents-2026-04-01`), that assumption fails. A session, the resource to which she sends events and from which she receives them, is stateful. It keeps the conversation history on the server, and its transcript persists until she deletes it. If finished pattern jobs should go away, deleting them belongs in her migration plan.

The plan should also record that Managed Agents is not eligible for zero data retention (ZDR). There is a single exception: self-hosted Managed Agents under Legacy ZDR.